A family law professor paused her clinic's setup to get to a hearing and wants to know whether she must begin again. The cold-start-interview skill in the legal-clinic plugin of Anthropic's claude-for-legal repository tells Claude to read the clinic's context file, `~/.claude/plugins/config/claude-for-legal/legal-clinic/CLAUDE.md`, and act on its state:

- If it does not exist, start the interview.
- If it contains `<!-- SETUP PAUSED AT: -->`, greet the user and offer to resume from that section.
- If it has `[PLACEHOLDER]` markers but no pause comment, the template was never completed, so offer to start fresh or resume where the placeholders begin.
- If it is populated, with no placeholders and no pause comment, treat it as configured and skip unless `--redo` is given.

With the pause comment in her file, she is offered the chance to resume.